**Cloud features aren't available yet** is a message on the **Unified HIPAA configuration** row of the **Data and privacy** page in Claude's organization settings. It appears instead of an end time when a Claude Enterprise organization with Zero Data Retention for Claude Code applies the unified HIPAA configuration. Anthropic turns Zero Data Retention off automatically, usually about an hour after applying. Until then, cloud sessions, cloud scheduled tasks, and Remote Control stay unavailable. Setup can start when the message disappears; if it is still there a day after applying, contact the Anthropic account team.